Kofi's grandmother told him on the phone that she had sent him Claude for his first year of graduate school, along with a note. Kofi has been waiting for her to read him a code and isn't sure what he should be looking for.

If she bought a Claude gift subscription with email delivery, back when purchasing was available, it went straight to him. With this option, the recipient received the gift directly in their inbox, in an email that included the giver's personalized message and a redemption button. Kofi should search his mail for that email, where he'll find both her note and the button. Redemption happens on the web at claude.ai/gift/redeem, and previously purchased gifts expire 365 days after the purchase date.